Tuan Lim, a data engineer, was about to add a database plugin to Claude Code and wanted a quick inventory of what it would bring along before he committed.

Inside a Claude Code session, he can run `/plugin` and select the plugin. The details pane includes a **Will install** section that lists the plugin's commands, agents, skills, hooks, and MCP and LSP servers. That gives him the shape of the plugin at a glance.

The list has a limit. Hooks are shell commands that run at points in Claude Code's lifecycle, such as before or after a tool call, and **Will install** reveals that a hook exists without revealing the command behind it. To see that command, Tuan has to open the plugin's source and read `hooks/hooks.json`.